**Q: My loop grabs the first `tool_use` block from each response, runs it and replies. Is that still fine with the Claude computer use toolset?**

No. With `computer_toolset_20260801`, Claude often sends several `tool_use` blocks in one turn, known as a batch action, so reading just the first one drops the rest. Iterate over all of them and run them one after another, in order.

If one fails, stop executing. The blocks after it still need answers, so reply to each with this exact text:

```
Not executed: an earlier computer action in this turn failed.
```

For example, if a turn holds `left_click`, `type` and `screenshot` and the click fails, skip the other two and give both that reply. Each `tool_result` also needs `"toolset_name": "computer"`.